**Q: I added a connector in the Claude for Government admin Config page and typed in a bearer header. That stays on the server side, right? Users' machines never see it?**

No, users' machines do receive it. When an administrator adds a connector in Claude for Government and enters a bearer header on the Config page, that header is delivered to the Claude Desktop installation of each user. This fits how connectors work in Claude Desktop: the application on the user's device calls an administrator-added connector's endpoint directly, going through the system proxy if there is one, and outside the sandbox. Treat any value you put in that header field as something that will be present on every user's desktop.